A deployed Managed Agents MCP server quickstart (`managed-agents/mcp-server-typescript` in Anthropic's claude-quickstarts) connects to claude.ai through Settings → Connectors → Add custom connector. The URL is `https://<your-deploy>/mcp`, and authentication is Bearer token with the value of `MANAGED_AGENTS_MCP_TOKEN`. According to the quickstart, adding a connector by URL is typically org-admin only in Team and Enterprise organizations. An admin adds the URL and token once in org settings, and the connector then appears in every member's connector list to enable.